**Q: After we rolled out our status line, the "Session cost (estimate)" text above the message box disappeared. Did we break something?**

Nothing is broken. On Claude Desktop 4.16336.0 or later, in a third-party (3P) deployment where `inferenceModelPricingEnabled` is also on, the status line replaces the "Session cost (estimate)" line. The status line is your organization's own text, printed by the program named in the `sessionStatusLine` key. If you still want users to see the cost, have your program print it. Claude Desktop passes the session's estimated cost in the JSON input as `cost.total_cost_usd` while `inferenceModelPricingEnabled` is on and the session has an estimate.